A retailer's platform engineer creates a Google Cloud key for a Claude-based product-description generator. When he tries to give Anthropic's service account permission on the key, the grant is blocked, even though he holds `roles/cloudkms.admin`.

During setup of customer-managed encryption keys (CMEK) with Google Cloud KMS, one known cause is domain restricted sharing. If the Google Cloud organization enforces this policy, `constraints/iam.allowedPolicyMemberDomains`, it blocks the grant to Anthropic's service account.

He has two ways to clear it:

- Add a project-level exception to the constraint.
- Allow Anthropic's Cloud Identity customer ID. To get that ID, he contacts Anthropic.

With either change made, he can retry the grant to `anthropic-cmek-client-us@gcp-anthropic-cmek-clients.iam.gserviceaccount.com`. Checking for this constraint is one of the prerequisites before CMEK setup starts.